**Anthropic's cautions about computer use**

Computer use in Claude Cowork and Claude Code, where Claude controls the screen to finish tasks, is still early compared to Claude's ability to code or interact with text, Anthropic says. The company notes that Claude can make mistakes and that threats are constantly evolving even as it improves its safeguards. Its recommendation is to start with apps the user trusts and not to work with sensitive data. For this reason, some apps are off-limits by default.